**How to prove your test detects prefix changes**

Break a conversation on purpose and see whether the Claude API reports it. Run a session from your own code against a preserved thinking model like `claude-sonnet-5-6`, and add a `system` prompt to request three alone. The response's `input_transformations` array should name the thinking blocks positioned after that edit; an empty list means you should verify that any thinking block exists in the history. Every request in the session needs the `thinking-binding-controls-2026-08-01` beta header along with `prefix_mismatch_behavior: "drop_block"`.